Claude Platform on AWS gives developers access to the full Claude Platform, and Anthropic operates it. According to Anthropic, new features and betas typically arrive on the same day as they do on the native Claude Platform. It is one of the developer-facing ways to build with Claude and AWS, alongside Claude on Amazon Bedrock, which runs through AWS's own service.